Under about 35 words, a single thought, the student as subject, and everyday wording ahead of any technical term, which is placed in parentheses afterward: these are the marks of a sentence written as a teacher's note instead of an assessment specification. Claude is instructed to write the prose fields of a math check's teacher guide this way by the `k12-check-for-understanding` skill, one of the K-12 teacher skills in Anthropic's `anthropics/k12-teacher-skills` GitHub repository.